**Q:** Which parts of anthropic-sdk-rust are hand-written?

**A:** The CLAUDE.md of Anthropic's Rust SDK for the Claude API lists these as hand-written:

- `src/helpers/`
- `src/platforms/`
- `src/credentials/`, except for `cache`
- the `custom` modules of `src/dispatch`, `src/error` and `src/telemetry`
- `src/lib.md`
- `examples/`
- `README.md`

When hand-written code needs to extend a generated type, it does so through a helper. A helper adds methods to the generated type from the helper's own file, in an `impl` block. The repository's own rules cover all of these hand-written parts of the crate.